# FAQ: handing a Developer API key to your code

A Developer API key is a secret created in the Claude Console that goes along with each request to Claude. These questions cover where it goes.

**Do I have to pass the key to the Python SDK myself?**
No. The Claude SDKs and the Claude CLI look for it in the `ANTHROPIC_API_KEY` environment variable. If your application fetches the key from a secrets manager, pass it to the constructor:

```python
client = Anthropic()  # reads ANTHROPIC_API_KEY
# Or pass a key that you load from a secrets manager:
# client = Anthropic(api_key=key_from_your_secrets_manager)
```

**What if I call the Claude API over plain HTTP?**
Put the key after `Bearer` in the `Authorization` header:

```http
POST /v1/messages
Authorization: Bearer YOUR_API_KEY
anthropic-version: 2026-10-21
content-type: application/json
```

**Older scripts use `x-api-key`. Is that still an option?**
Yes, `x-api-key` is a legacy header that can carry the key in place of `Authorization`. Pick one of the two for each request and don't send both.

**A cURL sample I copied runs `ant auth print-credentials`. Where does my key fit?**
That sample relies on CLI sign-in, so its header is `Authorization: Bearer $(ant auth print-credentials --access-token)`. Replace it with `Authorization: Bearer $ANTHROPIC_API_KEY` to authenticate with the key.

**Can I paste the key into the script to save time?**
Don't. Keys stay out of source control, client-side code, and prompts. Their home is a secrets manager, and they should be rotated on a schedule. Disable or delete any key you think has leaked.